A quant has a notebook full of hunches about market patterns but spends most of his week poking through datasets, writing code and running historical tests. He wonders what he could hand off. Anthropic's guide "The AI investment firm" covers his job under the front-office quantitative research seat. There, Claude takes on three things: data exploration, signal code and backtests. Coming up with new ideas to test stays with the team. Anthropic's reasoning in the guide is that Claude can take on routine work so that people focus on work requiring judgment. For the quant, that means he supplies the ideas, and Claude does the exploration, coding and backtesting.